After every change to a fitness app, a tester walks through the same sign-up screens by hand: press a button, enter a name, swipe down, look at the result. She wonders whether an agent could operate the app on a virtual phone and show her what appears.

The Devices feature of the Expo connector, listed on the Claude marketplace, is meant for this. It starts iOS simulators and Android emulators, which are virtual devices running in the cloud, and then lets the agent tap, type, scroll and take screenshots to check the app.

Five automation tools are listed for the Expo connector:

```
automation_find_view
automation_scroll
automation_take_screenshot
automation_tap
automation_type
```

Her manual routine lines up with these names: `automation_tap` for the button, `automation_type` for the name field, `automation_scroll` for the swipe, and `automation_take_screenshot` for the view of the result.